Before reaching Next Token Prediction or any other core topic, a learner following the Claude Academy course "AI Capabilities and Limitations" in order meets three opening lessons. The first is "Intro to AI Capabilities and Limitations", the second is "What We Mean by AI", and the third is "How AI Gets Its Character". The course groups this trio under the section heading "Getting started".